A web app running inside Zoom often needs to know which meeting it is in, who is using it, where it is displayed and who else is present. Meeting ID, topic and status come from `getMeetingContext()`, while user name, role and participant ID come from `getUserContext()`. The current running context is obtained with `getRunningContext()`, and the participant list with `getMeetingParticipants()`. These Zoom Apps SDK methods appear among the common APIs in the zoom-apps-sdk skill of the partner-built Zoom plugin, kept in the anthropics/knowledge-work-plugins repository.